**Is there a Claude plugin for converting CAD files, and does it work on files kept on my own PC?**

Yes. 3D CAD Converter is a plugin listed in the Claude marketplace, and its purpose is to let an AI agent use the 3D CAD Converter program on a Windows PC. The listing names STEP, IGES, STL, OBJ, FBX, glTF and 3MF among the file types it converts, along with other 3D and CAD files. According to the listing, it runs locally on your files. The platform it names is Windows, and the listing page has an "Add to Claude" button for adding the plugin.